**Our bootstrap server returns a Foundry gateway URL, but Claude Desktop on 3P acts as if it never got it. The gateway is on a different host than the bootstrap server. Related?**

Very likely. `inferenceFoundryBaseUrl`, the key for a gateway or proxy in front of Azure AI Foundry, is origin-pinned: a URL that a bootstrap server delivers must share the origin of `bootstrapUrl`, or Claude Desktop drops it. The limit is lifted when `bootstrapOidc` is set. It also does not apply to a value set in an MDM profile, the local configuration file or the Enterprise Admin Console, so any of those can carry a URL on another origin. Check consent too: a bootstrap-delivered value by default applies only after the user approves it, unless machine-scoped device management set that server's address.